**Q: My handler looks for `input.action` to decide what to do, but with `computer_toolset_20260801` that field is missing. Where's the action?**

It is the block's `name`. In this toolset of the Claude API's computer use tool, every action is its own member tool. Claude returns a `tool_use` block that names the member, carries `"toolset_name": "computer"`, and has an `input` containing only that member's parameters. No `action` field is sent.

A shift+click looks like this:

```json
{
  "type": "tool_use",
  "id": "toolu_01Qg8m3XqC5aRy7tD2eS4jUg",
  "name": "left_click",
  "toolset_name": "computer",
  "input": { "coordinate": [500, 300], "text": "shift" }
}
```

Update your handler to check `toolset_name` together with `name`, then pass `input` to the matching implementation.